**Suggested uses of the Areta plugin**

Areta's listing in the Claude marketplace suggests several ways to use the plugin with Claude: "Reflect on your week, recover commitments, or develop a project from the goals and constraints you have already discussed." Per the same listing, Areta works from memories, which it creates out of conversations captured with the user's wearable.